`/workspace` can't be created with `mkdir` on macOS, because the root volume there is read-only. For a self-hosted Claude Managed Agents (beta) worker on a Mac, choose a working directory that you can write to, such as a `workspace` directory in your home directory. With the `ant` CLI:

```bash
mkdir -p "$HOME/workspace"
ant beta:worker poll --workdir "$HOME/workspace"
```

Memory stores add their own host requirements, and a macOS host has to be prepared before you use them.